**Finding out later why a customer is on hold**

Days after a customer's refreshes stopped, you may need to know what stopped them. Anthropic's Linked billing refresh sample (Claude Platform OAuth, a Beta Service) leaves the answer in the stored token record, next to `on_hold`:

```python
hold_reason: str | None = None  # "lost" or "invalid_grant"
```

That is the Python name; TypeScript, Java and PHP use `holdReason`, and C# and Go use `HoldReason`. The hold marks a refresh token that must not be resent, so each call to `refresh_connection()` for that customer fails with `RefreshOnHoldError`, named `RefreshOnHoldException` in C#, Java and PHP.